**Q: We have a pile of sequences. When I tell Claude to enroll someone with the Common Room compose-outreach skill, how is the sequence chosen, and whose mailbox sends?**

A: The skill has Claude list the enrollment destinations with `commonroom_list_action_destinations`, using the action `enroll_in_sequence`. From that list Claude recommends the sequence whose name or steps fit the hook (the signal that the outreach is built around) and tells you why. For the sender, Claude asks for the sending mailbox when the provider needs one, while Zoom Engage sends as the seller by default. If the Sequences category is disabled, the skill tells Claude to stop and say that a workspace admin can allow it.